Aisha, a corporate paralegal supporting a hotel group's secretary, has collected the signed board approvals that directors gave outside meetings. She wants to know which drafting habits setup will capture and where she can check them afterward.

The cold-start-interview skill in the corporate-legal plugin, part of Anthropic's claude-for-legal repository, tells Claude to extract five things from the consents repository or from uploaded seed consents. They are the house resolution language in exact phrasing, recital structure (the depth and style of WHEREAS / NOW, THEREFORE), authorisation language delegating to officers at the end, counterparts and electronic signature language if present, and signature block format.

These are written to `**Consents repository:**` and `**Consent format:**` under `## Board & Secretary` in `~/.claude/plugins/config/claude-for-legal/corporate-legal/CLAUDE.md`. The repository or seed consents are required for the written-consent skill.